Drafting a runbook, updating one and verifying one, each by way of a pull request (PR), are tasks covered by skills in a Claude marketplace plugin for Claude Code. That plugin is Docsworth, whose listing describes "skills to draft, update and verify runbooks through PRs." The same entry also lists an MCP server that restricts its citations to canonical pages within their review SLA, or service-level agreement.